**Yesterday I spent ages teaching Claude Code our project's conventions. I figured re-explaining them in each new session is just part of the deal. Is it?**

No. Record those conventions in CLAUDE.md, and every Claude Code session starts with that context instead of Claude relearning it.

You don't have to write the entries by hand. When Claude keeps repeating a mistake, turn your correction into a rule:

```text
you keep using default exports when this project uses named exports. add a rule to CLAUDE.md so this stops happening
```

At the end of a productive session, you can also ask Claude Code what is worth keeping:

```text
summarize what we did this session and suggest what to add to CLAUDE.md
```